A market research assistant on the Claude API fetches competitor pages, some of them slowly. When a slow fetch finishes, the developer's code appends the page text to the system prompt so that Claude will notice it.

Fetched text doesn't belong there. Tool output should stay inside `tool_result` blocks rather than `system` prompts or plain user `text` blocks, because it can carry instructions planted by an attacker.

All tool output should be treated as untrusted. With async tools, where a result can appear well after its call, that covers first results, late results, and the output of every other tool while a call is running. The developer should return each fetched page in a `tool_result` block. This lowers the risk of injection but doesn't remove it, so risky steps still need checks in the application's own code.